CCU stands for Claude Consumption Unit, the denomination in which Claude in Microsoft Foundry expresses usage. Billing runs through the Azure Marketplace, and the charges land on your Azure bill. A CCU is not a prepaid credit: customers hold no CCU balance, and they make no CCU commitment.